Reading a file or directory, writing a whole file, swapping one piece of text and adding text after a given line are the operations Claude can request through the Claude API's text editor tool. Every one of them names a `path`, which the application must check against its project root before acting. In a `tool_use` block for `text_editor_20250728`, the chosen operation appears as `tool_use.input.command`, with the value `view`, `create`, `str_replace` or `insert` respectively.